**`"state": "disabled"` on an organization webhook endpoint**

`"state": "disabled"`, sent in an Admin API update, stops deliveries to an organization webhook endpoint (Claude API, beta). Deleting the endpoint is the other way to stop them.

```json
{"state": "disabled"}
```

An update with `"state": "enabled"` reverses it, and the same value revives an endpoint that Anthropic disabled. Events that occur while the endpoint is off are skipped and never delivered afterward. Once it's enabled again, catch up by checking the encryption keys, buckets, or user profiles behind the events you subscribe to.